**Q: Which admin tools in the Navan plugin for Claude deal with transactions and their receipts?**

The Navan listing in the Claude marketplace names six tools under the `expense___admin_` prefix that concern transactions:

- `expense___admin_searchTransactions`
- `expense___admin_getTransactionDetails`
- `expense___admin_getTransactionActivity`
- `expense___admin_updateTransaction`
- `expense___admin_getTransactionReceiptDownloadUrl`
- `expense___admin_getTransactionReceiptOcr`

Going by their names, the first four cover searching transactions, getting a transaction's details, getting its activity and updating it. The last two concern a transaction's receipt: one refers to a download URL, the other to OCR (optical character recognition). These tools belong to a plugin whose listing says users can query and analyze Navan transactions and receipts via Claude.